**I disabled network egress for Claude's code execution. That cuts off our MCP connections as well, doesn't it?**

It doesn't. The network egress setting restricts code running in Claude's sandbox for code execution and file creation. If MCP (Model Context Protocol) integrations are enabled, network communication through those connections stays possible whatever the egress setting is. File transfers with connectors are included, so files can still move that way while egress is off. Organizations should evaluate their MCP configurations separately and not count on the egress toggle to cover them. In practice, that means reviewing which MCP integrations are enabled as its own step.